**Change description: add the support-triage agent to Terraform**

*What this change does.* It defines a Claude Managed Agents agent and its environment through the beta `anthropics/anthropic` provider, and exports both IDs.

```hcl
resource "anthropic_beta_environment" "dev" {
  name   = "triage-env"
  config = { cloud = { networking = { limited = {} } } }
}

resource "anthropic_beta_agent" "assistant" {
  name  = "Support Triage"
  model = { id = "claude-opus-5-6" }
  tools = [{
    agent_toolset_20260401 = {
      default_config = { permission_policy = { auto = {} } }
      configs = [
        { web_fetch = { enabled = false } },
        { web_search = { enabled = false } },
      ]
    }
  }]
}

output "agent_id" { value = anthropic_beta_agent.assistant.id }
output "environment_id" { value = anthropic_beta_environment.dev.id }
```

*Notes for reviewers.*

1. `{ auto = {} }` is deliberate. It is how the provider spells the API's `{"type": "auto"}`, with the type's value serving as the key.
2. The toolset entry has two parts. `default_config` carries the default policy, and `configs` lists per-tool settings, each keyed by the tool's name. Here the two web tools are disabled.
3. `model` is written as an object containing `id`, which is the shape the resource takes.

*Follow-up for the application team.*

- Applying this starts nothing. Terraform doesn't create sessions, so the service must read `agent_id` and `environment_id` and start sessions itself.
- Under the `auto` policy, a tool call can wait for the client to approve or deny it. The service needs to be ready to answer.

*Rollout.* The plan will be shown to the service owner, and `terraform apply` runs only after they agree.